A developer at a small agency scripts ad production and asks whether a single command can make a UGC (user-generated content) style ad and caption it too. The auto-subtitle reference of the QuickDesign skill, in the anthropics/claude-plugins-community repository, described such a feature as planned. An `--auto-subtitle <style>` flag on `quickdesign video generate` would chain the subtitle step automatically after the final concatenation of segments, producing a full UGC ad with captions in one command, and `--no-auto-subtitle` would opt out. When the reference was written, the flag had not yet shipped.

The flow the reference gives for the meantime has two steps: generate the video clean, without Seedance subtitles, then caption the final concatenated output separately.

```bash
quickdesign video subtitle ./final.mp4 -o ./final-subbed.mp4 --wait
```